**Pairing session: three pods, three `doctor` results**

Two engineers are checking a Claude Enterprise MCP tunnel on Helm after pointing it at the network's HTTP forward proxy. They use the tunnel client's `doctor` command, which shows how the client reaches Anthropic.

**Lena:** The change is applied. Can I run `doctor` now?

**Kofi:** Not until the rollout ends and this list has no old pod in it.

```bash
kubectl -n mcp-tunnel get pods -l app.kubernetes.io/component=gateway
```

Our install is called `mcp-tunnel`, so the command works as written. An install with a different name puts that name there instead.

**Lena:** It lists three new pods. Is testing one enough?

**Kofi:** No, every pod in the list gets checked.

**Lena:** The first pod has an `auth` line that starts with `FAIL`. Should I edit the address?

**Kofi:** Run it once more before touching anything. A deployment at Anthropic can make that line fail briefly.

**Lena:** It says `OK` now. What if it had failed twice?

**Kofi:** Then we'd check the forward proxy's address and settings, and look up the message among the tunnel client errors.

**Lena:** Looking closer, one `relay.anthropic.com` hostname has no `path` line that names our forward proxy, and the other two pods show the same thing.

**Kofi:** That has two places to look. The tunnel client needs the address, which on Helm goes under `tunnel.client.extraEnv`, and no `NO_PROXY` entry may match the hostname.

**Lena:** The address is there, but a `NO_PROXY` entry matches.

**Kofi:** Remove it and apply the change. Then wait for the new rollout and run `doctor` on each pod again.